**How long can a URL be before the Claude browser toolset truncates it? One of my tabs holds a huge `data:` address.**

The cut comes at 4,096 characters. In the browser toolset (beta in the Python and TypeScript SDKs), that applies to each tab's URL, each download's URL, and the URL that your driver's `navigate` returns. The SDK also trims the ends and converts line breaks and other control characters to spaces. It does not parse the URL. Your `data:` URL's contents therefore reach Claude up to the cutoff, as the driver wrote them. So do the path in a `file:` URL and any username or password in a URL.